**I shipped a change to how we build the authorization URL for Claude sign-in, and our callback traffic dropped to zero. Shouldn't errors still hit the callback?**

Not this kind. In signing in with Claude (beta), a standard authorization request with a missing or invalid parameter ends on an error page, and no redirect to your app follows. Your callback stays silent, which matches what you're seeing.

The fix is in your code: compare the request you now send to `https://auth.claude.com/oauth/authorize` with the earlier one, and correct the dropped or malformed parameter. If the change added a scope, check that too. A scope that isn't allowed for your app also yields an error page with no redirect, and you solve that by enabling it on the **Permissions** tab or not requesting it.